"The errors are gone, so are we finished?" asks the product owner of a screenplay-feedback service that has just moved from Claude Opus 5 to Claude Fable 5.2. Its reasoning depth, budget and instructions were all tuned months ago on the old model.

Three jobs remain. First, re-run the effort sweep, which means testing the `effort` levels against the service's own evals to see which suits script notes. Claude Fable 5.2 supports all five levels and defaults to `high`.

Second, re-baseline cost and latency. Claude Fable 5.2 costs $8 USD per million input tokens and $40 USD per million output tokens, compared with $5 USD and $25 USD for Claude Opus 5.

Third, review the system prompts, skills and other instructions that were carried over, because they were designed for an earlier model.